Piping the whole identity token through a base64 tool gave only garbage to the developer of a birdwatching app's sighting-summary worker. He wants to see what the token says, because the Claude API refuses it.

The worker uses Workload Identity Federation on Claude Platform, where a JWT from the identity provider, called the assertion, is exchanged for a short-lived Anthropic token. With the assertion that was sent stored in `$JWT`, this command prints its claims:

```bash
jq -rR 'split(".")[1] | gsub("-";"+") | gsub("_";"/") | @base64d | fromjson' <<< "$JWT"
```

It takes the second dot-separated part, swaps `-` and `_` for `+` and `/`, decodes the result and parses the JSON. He can then compare `iss` with the registered issuer's `issuer_url`, and `aud`, `sub` and other claims with the federation rule. The Claude Console's authentication history usually makes this step unnecessary.